**One ticket that should be two**

An ice-rink booking service checks its Access Transparency records twice, once with Anthropic's `axt-verify` tool and once with an in-house script. After a signing key replacement is announced, someone files a single task, "update both checkers," with one due date.

The deadlines differ when a new key replaces the ECDSA key of the transparency log (beta, Compliance API). The switch date is the day the new key starts signing.

- **`axt-verify`:** upgrade on the switch date. The release carrying the new key is published that day, and a release without the key in use fails with exit status `1`.
- **In-house script:** add the new fingerprint and its switch date before that day. Anthropic's published key fingerprints table announces a planned key at least 30 days ahead.

Splitting the task gives the script an earlier due date.